**Timing limits on reversing a tool call in Claude Code**

Once Claude Code has run a tool, a hook that fires afterward has no way to take the action back: the file is edited or the command has finished. Denying a call is possible beforehand, on the `PreToolUse` event. The event that arrives after execution, and for that reason can't reverse anything, is `PostToolUse`.